A Claude Code cloud session executes on cloud infrastructure instead of the user's own machine. Anthropic's Compliance API generally does not include these sessions. The remote session endpoints make one exception: they return a Claude Code cloud session when it belongs to a project in the new projects experience, and they leave it out in every other case.